Progressive disclosure is one of the key design decisions behind Brand Voice, Tribe AI's plugin for Claude Cowork. The plugin's README defines it in three layers: frontmatter is lean, `SKILL.md` is focused, and detail lives in `references/`. The `guideline-generation` skill shows the pattern, with its scoring methodology and output template placed in reference files.

```
└── guideline-generation/
    ├── SKILL.md
    └── references/
        ├── confidence-scoring.md
        └── guideline-template.md
```